Two conditions cause a new spend ceiling to be rejected with a 400 error on a Claude Managed Agents session on Amazon Bedrock. In the first, the new limit does not exceed the list cost that the session has already consumed; an equal value also fails. In the second, the session has used a model without a list price. Both checks apply to a `budget` object, whose limit is `max_list_cost`, in the beta Update Session request (`POST /anthropic/v1/sessions/{session_id}`). A request with `"budget": null` bypasses them, and has no effect when the session has no budget.